**Our support bot on Claude has a house tone we won't give up. If I give the eval tuning loop a wide-open scope, is the tone fair game?**

Not if you put it on the off-limits list. In the `/claude-api hillclimb` workflow, "whatever moves the target" is an acceptable scope, but it comes paired with a question about which parts of the prompt or code must be left alone. That list is a hard constraint, and it holds even where an edit looks as if it would help.

The question is asked despite the open scope because there is almost always something to protect. A tone requirement like yours is one typical entry. A compliance disclaimer and a tool that is contractually required are two others. Name them before the loop starts.